**Our inventory bot already uses tools. What do we gain, and what are the catches, if we add thinking?**

Thinking alongside tool use lets Claude reason about which tool to select and about how to process the results. The Claude API attaches two limitations.

The first concerns `tool_choice`. Manual extended thinking (`type: "enabled"`) supports only `{"type": "auto"}`, the default, or `{"type": "none"}`. Adaptive thinking (`type: "adaptive"`) accepts forced tool use except on certain listed models, and an accepted forced call skips thinking.

The second concerns your message history. During tool use, the `thinking` blocks of the last assistant message must be passed back to the API. Returning the response's whole `content` array unchanged, together with the tool result, meets that requirement.